Rejection, not shortening, is what the Claude API does with a request that has grown oversized because of a tool result. Consider `find . -name "*.py" | xargs grep "pattern"` on a big repository with a very common pattern: the matches can run long, and the API will not truncate them. Application code has to reduce that text before sending it back to Claude. This output limit applies to any implementation of the bash tool, where the application runs the shell commands that Claude requests.